A client developer copied a very long retention value into every background request to a Model Context Protocol (MCP) server, then noticed that outputs stayed retrievable well after the work ended. SEP-1686 (Tasks, created 2025-10-20) warns about this: task results may persist longer than the original request took to execute. For sensitive operations, the requestor (the side that sends the request) should carefully consider the security implications of extended retention, and may want to retrieve results promptly and request shorter `keepAlive` durations. `keepAlive` is the requested time in milliseconds to retain results after completion, set under this `_meta` key:

```json
{
  "modelcontextprotocol.io/task": {
    "taskId": "786512e2-9e0d-44bd-8f29-789f320fe840",
    "keepAlive": 60000
  }
}
```

This format belongs to the experimental tasks feature of the `2025-11-25` specification, and SEP-1686 keeps it as a historical record.